Running an agent that Terraform manages happens outside `terraform apply`. The configuration, written for Anthropic's Terraform provider, exposes values such as the agent's `id` and the `environment_id`, and your code hands them to the SDK method that creates a session. The split exists because a Managed Agents session is not a Terraform resource in this provider. For scheduled starts, use a scheduled deployment instead.